The Papermark plugin for Claude has a group of tools for data rooms, Papermark's secure workspaces for deal documents. For the rooms themselves, the tools include `create_dataroom`, `get_dataroom` and `delete_dataroom`. For folders in a room there are `create_dataroom_folder`, `get_dataroom_folder` and `delete_dataroom_folder`. For a room's documents there are `attach_dataroom_document`, `detach_dataroom_document` and `list_dataroom_documents`.